**Pretty sure effort control still needs its beta header, because that's how we enabled it on Claude Opus 4.5. Keep it for Claude Opus 5.6?**

No, take it out. Claude Opus 5.6 needs fewer headers than Claude Opus 4.5, and `effort-2025-11-24` is one to remove during that migration. You set the level in Messages API requests with `output_config.effort`.

Two other headers deserve attention while you have the file open. Remove `interleaved-thinking-2025-05-14` as well. If you send `fine-grained-tool-streaming-2025-05-14`, replace it with a setting on the tools themselves:

```text
eager_input_streaming: true
```

Add that to each user-defined tool that needs fine-grained streaming. Also note that the default effort drops from `high` on Claude Opus 4.5 to `medium` on Claude Opus 5.6.